**Finding a starter example for question answering over documents with Claude and LlamaIndex**

Developers who want Claude to answer questions from their own documents, and who work with LlamaIndex in Python, need a pipeline that indexes text, retrieves from it and produces an answer. This pattern is called RAG, short for retrieval-augmented generation. A basic worked version appears in the Claude Cookbook under the title "RAG pipeline with LlamaIndex". Ravi Theja is its author, the publication date is March 1, 2024, and the model it configures is Claude Opus 5.5.